A design agency's operations lead keeps a spreadsheet of who belongs to the branding, web, and video teams. Whenever someone moves, he re-shares projects by hand and adjusts their spending cap. On a Claude Enterprise plan, groups replace that spreadsheet.

A group is a collection of members, such as a team or department, and it serves three purposes. First, it can carry a spend limit: all members share a per-user limit, and the group can optionally have one shared monthly budget. Second, it controls access, because custom roles assigned to a group can determine its members' capabilities and permissions. Third, members can share a project, skill, or plugin with the group so that everyone in it has access, and that access follows membership as it changes. When a designer leaves the web group for video, the shared resources she can reach change with her.